**Q: Need my Python script to wait until a Claude batch is done. Pattern?**

Poll the Message Batches API in a loop: fetch the batch again, stop on `"ended"`, and otherwise sleep. In this Anthropic Python SDK example, `client` is `anthropic.Anthropic()` and `message_batch` is the object that `client.messages.batches.create(...)` returned.

```python
import time

while True:
    batch = client.messages.batches.retrieve(message_batch.id)
    if batch.processing_status == "ended":
        break
    print(f"Still processing: {batch.request_counts.processing}")
    time.sleep(60)
```

Each pass calls `retrieve` for the current state, then `time.sleep(60)` pauses for a minute. `batch.request_counts.processing` is the number of requests still in progress. Expect the loop to exit within 1 hour for most batches, and allow for a run of up to 24 hours.